# Decision guide: choose a Claude product by where the work happens

Several Claude products differ mainly in the place where you and Claude work. Find your setting below.

**On your desktop, while you do something else: Cowork.** Hand Claude a goal and check back later for completed work. Results range from polished documents to organized files and synthesized research.

**In a Slack channel, with colleagues watching: Claude Tag.** It adds Claude to channels as a teammate. The whole team can see what Claude is doing, steer it, and hand it work.

**Inside the Office apps: Claude for M365.** Claude is available in Word, Excel, PowerPoint, and Outlook, and it bases its answers on your organization's documents. Pick it to draft email, docs, and decks there, for example to convert a document into slides.

**In a terminal or IDE: Claude Code.** This is the agentic tool for coding with Claude.

One more product is chosen by the kind of work rather than the place. **Claude Science** runs literature reviews, data analyses, and computational workflows in Claude, so it suits anyone who needs to analyze literature and data.

Two quick tests settle common close calls:

- For delegated work, ask who needs to follow it. A goal you hand off from your own desktop points to Cowork. Work that a whole channel should see and steer points to Claude Tag.
- For a document, ask where you want to draft it. If the answer is Word or PowerPoint, use Claude for M365.